# How to Start Live Transcription and Choose Languages in the Zoom Video SDK for Web

These steps follow the live transcription guide in the Zoom plugin, a partner-built Claude plugin in Anthropic's knowledge-work-plugins repository. Live transcription must be enabled on the Zoom account, and the session must have the feature available.

**Step 1. Turn transcription on.** After joining the session, get the transcription client and call `startLiveTranscription()`, which is the call that enables live transcription.

```javascript
const transcriptionClient = client.getLiveTranscriptionClient();
await transcriptionClient.startLiveTranscription();
```

**Step 2. Declare the spoken language.** The app should tell the system what language the user is speaking. Languages are values of the `LiveTranscriptionLanguage` enum.

```javascript
import { LiveTranscriptionLanguage } from '@zoom/videosdk';

await transcriptionClient.setSpeakingLanguage(
  LiveTranscriptionLanguage.English
);
```

The guide lists ten enum values by name: English, Spanish, French, German, Italian, Portuguese, Russian, Chinese, Japanese and Korean. Each is written as a member of the enum, as in `LiveTranscriptionLanguage.Korean`. That list ends with the comment `// ... and more`, so the ten names are not the whole enum.

**Step 3. Add translation only if it is wanted.** Translation is optional. An app that only needs captions in the spoken language can stop after step 2. An app that needs translated text calls `setTranslationLanguage()` with a target language, and calling it with no argument disables translation.

```javascript
await transcriptionClient.setTranslationLanguage(
  LiveTranscriptionLanguage.Spanish
);

await transcriptionClient.setTranslationLanguage(); // No argument
```